# When a gateway's upstream rejects what Claude Code sends

An LLM gateway forwards Claude Code's requests to an upstream, the service that hosts the model. Claude Code includes certain fields when it talks to an Anthropic-format endpoint, and an upstream that doesn't accept them answers with a `400`.

One family of these errors names `context_management`, says `Extra inputs are not permitted`, or lists other unrecognized fields. The first remedy suppresses most pre-release fields:

```bash
export CLAUDE_CODE_DISABLE_EXPERIMENTAL_BETAS=1
```

The flag doesn't gate every beta. For those it misses, set the `CLAUDE_CODE_USE_*` variable that matches the provider, so that Claude Code limits its requests to what that provider accepts.

A second family names `thinking` or `adaptive`, as in `Input tag 'adaptive' found`. Claude Code requests adaptive reasoning for Claude Opus 4.6, Claude Sonnet 4.6, Claude Haiku 5.5, Claude Fable 5, and later models, and the error shows that the upstream model build doesn't accept it. Upgrading the gateway's upstream resolves it. Opus 4.6 and Sonnet 4.6 have an alternative that works from the client:

```bash
export CLAUDE_CODE_DISABLE_ADAPTIVE_THINKING=1
```

Claude Code also has model configuration capability variables, such as `ANTHROPIC_DEFAULT_OPUS_MODEL_SUPPORTED_CAPABILITIES`, which declare what a pinned model supports. They are no help for the adaptive reasoning error behind an `ANTHROPIC_BASE_URL` gateway, because they apply only to provider configurations such as `CLAUDE_CODE_USE_BEDROCK` and `CLAUDE_CODE_USE_VERTEX`.